**Identity in the Rate Limits API: what a group is and how to track one**

A call to `/v1/organizations/rate_limits`, an endpoint of the Claude Platform Admin API, returns the limits applied at the organization level to the Messages API and its supporting resources. Other products fall outside it. Claude Managed Agents limits, for instance, are absent from the response.

The unit of the response is the rate limit group, with one entry per group. Several model versions can belong to a single group and share its limits, while separate groups exist for the Message Batches API and the web search tool. A caller interested in one kind of group filters with the `group_type` query parameter.

Consider this abbreviated entry:

```json
{
  "id": "rlt_01NwFawrTvAijwqn8AjKVBPS",
  "type": "rate_limit",
  "group": {
    "type": "model_group",
    "id": "rlg_01Hq7YkP3mZ9dTwRx4cVbN2s",
    "display_name": "Claude Opus 5.5"
  },
  "models": ["claude-opus-5-5", "claude-opus-5-6"]
}
```

Four fields look as if they could identify the group, and only one does so reliably. The outer `id` belongs to the entry and is different for each organization. The `models` list is rewritten when Anthropic moves a model between groups. The `display_name` is a label for display that might change, and only `model_group` entries have it. Here it doesn't even name every member, because Claude Opus 5.6 shares these limits with Claude Opus 5.5.

That leaves `group.id`, the opaque identifier with the `rlg_` prefix. Along with `group.type`, it is present on every entry. It has the same value in all organizations and on all workspace overrides, and it never changes. A company that compares two of its organizations, or maintains its own catalog of groups, matches entries on this field.